**A reader asks: I keep seeing "Claude Models on Google Cloud (Google managed)" next to "(Anthropic managed)". Can my `AnthropicVertex` client talk to both?**

They are two separate offerings with separate clients. "Claude Models on Google Cloud (Google managed)" is the current name for Claude on Google Vertex AI. Google operates it as part of Google Cloud's Agent Platform, and it has endpoints, a request format and a feature set of its own. `AnthropicVertex` is the client for that offering.

Claude Models on Google Cloud (Anthropic managed) is operated by Anthropic and follows the Claude API's request bodies and responses. Its SDK clients, which are in beta, have `GoogleCloud` in the name, such as `AnthropicGoogleCloud` in Python and TypeScript. Choose the client that matches the offering you subscribed to.